A freelance developer has just unzipped a video calling kit into a new Visual Studio project and wants to know where each piece belongs before touching any settings. The Windows build errors guide in the Video SDK skill of the partner-built Zoom plugin, kept in the GitHub repository anthropics/knowledge-work-plugins, gives the expected layout for a Zoom Video SDK for Windows project. One `SDK/` folder holds three subfolders: `bin/` for DLLs, `h/` for headers and `lib/` for libraries. Beside it, in the project root, sit the `.cpp` source file, the `.vcxproj` project file and `config.json`.

```
YourProject/
├── SDK/
│   ├── bin/
│   ├── h/
│   └── lib/
├── YourProject.cpp
├── YourProject.vcxproj
└── config.json
```

The same subfolder names appear in the guide's Visual Studio settings, which use paths such as `$(SolutionDir)SDK\h`, `$(SolutionDir)SDK\lib` and `$(SolutionDir)SDK\bin`.